A weight recorded two days after an operation cannot count as a pre-procedure weight, since the requirement is a weight documented before a specific procedure start time. Pre-procedure glucose has a similar cutoff, and the prompt sent to Claude states when the procedure began and requests the latest glucose preceding it. Giving Claude this precise time boundary for every question is the purpose of the patient-specific context added at runtime by Carta Healthcare's clinical data abstraction system, according to Anthropic's April 2026 article on the company.